Which data handling status does the Covered Models restriction qualify when Claude returns supporting passages from documents? It qualifies zero data retention, which is listed as eligible with restrictions applying to Covered Models. The neighboring status, HIPAA, is listed as Eligible and does not carry that qualifier. Reading the restriction as covering both would misstate the data handling terms of the Claude Platform citations feature.